**How should I lay out a plugin folder for Claude Desktop's org-plugins directory, and where does its name come from?**

In Claude Desktop on 3P, each subdirectory of the system-wide `org-plugins/` directory is one plugin, and the directory name is its canonical name. For example:

```text
org-plugins/
└── code-reviewer/
    ├── .claude-plugin/
    │   └── plugin.json
    ├── version.json
    ├── .mcp.json
    ├── agents/
    │   └── code-reviewer.md
    ├── commands/
    │   └── find-all-bugs.md
    └── skills/
        └── security-review/
            └── SKILL.md
```

`.claude-plugin/plugin.json` is the manifest. `version.json` holds the version that triggers updates, such as `{"version": "1.2.3"}`. `.mcp.json` lists the plugin's MCP servers. The `agents/`, `commands/`, `skills/`, and `hooks/` folders hold sub-agents, slash commands, skills, and hooks, in the Claude Code plugin format.